An empty version value is refused everywhere in the Claude Platform Compliance API, and so is one that is not available; the message repeats what was sent, as in `anthropic-version: "2026-10" is not a valid version`. Sending no version header at all yields `anthropic-version: header is required` on only some endpoints, the Security posture endpoint among them. Status 400 and type `invalid_request_error` apply in each case. The fix is to put an available API version on every request, in the `anthropic-version` header.